A freelancer is quoting a fixed price for a garden centre's plant-care chatbot. The feature that would impress the client most hasn't reached the standard Claude API, and she wonders whether she can use it today and what could shift under her quote.

She can try it today. Beta headers on the Claude API give access to experimental features and new model capabilities before they join the standard API. The request carries the feature's name in the `anthropic-beta` header.

Four caveats bear on the quote. A beta's rate limits or pricing may differ, which affects running costs. It may have breaking changes, which come with notice but mean maintenance work. It may be deprecated or removed. It may also be unavailable in some regions. Updates to beta features appear in the release notes.